**How to stop distributing a plugin that comes from a Git repository**

A Team or Enterprise owner who wants a plugin gone from a GitHub- or GitLab-synced marketplace in Claude makes the change in the repository. A sync updates the marketplace to match the repository, so the owner takes the plugin's entry out of `marketplace.json` and runs a sync afterward. This method fails for a marketplace that holds a single plugin, because syncing then leaves that last plugin in place.